`wheelScrollAccelerationEnabled` is a Boolean setting in Claude Code that governs mouse-wheel scrolling in fullscreen rendering, the alt-screen terminal renderer. At its default of `true`, Claude Code speeds up scrolling during fast scrolls. At `false`, each wheel notch scrolls at a constant rate. The key can go in any settings file, whether user, project, local, or managed.

```json
{
  "wheelScrollAccelerationEnabled": false
}
```